A sheet-music transcription service wants a nightly job that counts how many uploads exist. The developer reaches for the policy with "read-only" in its name, expecting it to show names and IDs and nothing deeper.

That policy is `AnthropicReadOnlyAccess`, an AWS managed IAM policy for Claude Platform on AWS. It grants `Get*`, `List*` and `CallWithBearerToken`, the action used for API key authentication. The two wildcards go well past metadata. In every workspace, whoever holds the policy can read file contents, skill contents, batch results, session conversation history and memory store contents. `GetFile`, for example, authorizes downloading a file's bytes along with its metadata, and `GetBatchInference` covers downloading results.

If the counting job needs only a list of uploads, a custom policy that allows `aws-external-anthropic:ListFiles` and leaves out the wildcards fits better. Add `CallWithBearerToken` on `Resource: "*"` if the job uses an API key.